**What counts toward 10GB in a Claude project**

Thumbnails and other copies that Claude makes of stored files take up room alongside the originals, and all of it counts toward a cap of 10GB per project. Separately, no single file can exceed 30MB. Both figures are the storage limits of classic projects in Claude. Check which kind of project you have before relying on them, because limits differ in the new version of projects.